**What `/oc-status` does and what it leaves alone**

The `/oc-status` skill, part of the litigation-legal plugin in Anthropic's claude-for-legal repository, prepares weekly status requests to outside counsel. It works from two files per matter: `matter.md`, which holds the current posture and open questions, and `history.md`, which holds recent events. The skill states several limits on its own role, compared below.

| Area | The skill does | The skill does not | What happens instead |
|---|---|---|---|
| Delivery | Produce drafts | Send emails | Counsel reviews and sends |
| Content | Ask what the files support | Invent specific questions from nothing | A thin `matter.md` yields a short email with broad status questions |
| Gmail failure mid-run | Log the failure and continue with markdown drafts | Retry | The user can retry after fixing authentication |
| `history.md` | Read it for context | Modify it | New events are logged with `/matter-update [slug]` |

Three of these limits hand a step to a person. An attorney decides whether an email leaves the building, the user repairs authentication when Gmail draft creation breaks, and the user records any new events that outside counsel's response brings to light. In that last command, `[slug]` stands for the matter's short identifier.

The content limit concerns the drafting itself. The skill tells Claude not to generate content it doesn't have, so the specificity of an email depends on how much `matter.md` contains.